The Contentsquare plugin for Claude lists 21 tools on its Claude marketplace page. They fall into a few groups: compute tools such as computeFunnel, top-error and top-page tools such as getTopErrorsByImpactOnGoal and getTopPagesBySessionsWithErrors, search tools such as searchSegments, and recommendation tools such as recommendGoals. The list also contains list-projects, getPageGroupsForMapping and submitMcpFeedback.